# Worked example: sizing and converting a 720p raw frame from the Zoom Meeting SDK on Windows

A developer records raw video with the Zoom Meeting SDK for Windows, writes it to `output.yuv`, and finds that it plays back corrupted. The Windows reference of the Zoom plugin, in Anthropic's knowledge-work-plugins repository, supplies what is needed to diagnose it.

**Reading the frame.** The `YUVRawDataI420` type reports its dimensions through `GetStreamWidth()` and `GetStreamHeight()`, both `uint32_t`. Suppose they return 1280 and 720. The pixel data comes from three `char*` plane buffers, `GetYBuffer()`, `GetUBuffer()` and `GetVBuffer()`. The total buffer length is available from `GetBufferLen()` (`uint32_t`) and the rotation angle from `GetRotation()` (`int`).

**Computing the size.** The format is planar YUV420, also called I420.

| Part | Formula | Bytes at 1280x720 |
|---|---|---|
| Y plane | `width * height` | 921,600 |
| U plane | `(width/2) * (height/2)` | 230,400 |
| V plane | `(width/2) * (height/2)` | 230,400 |
| Total | `width * height * 1.5` | 1,382,400 |

At 640x360 the same formula gives only 345,600 bytes, so the byte count depends on the resolution.

**Finding the fault.** The reference names mixed resolutions or incorrect parameters as the cause of a corrupted YUV file. The developer first checks the console output for resolution changes. If the resolution changed during recording, the app should create a new file each time that happens. The last check is that the ffmpeg command states the actual resolution, which for this recording is:

```cmd
ffmpeg -video_size 1280x720 -pixel_format yuv420p -f rawvideo -i output.yuv output.mp4
```